Labeled positive and negative cases belong in the dataset of a Claude app eval, and their presence changes how results should be summarized. Positives are inputs where the target condition holds, and negatives are inputs where it does not. With both kinds labeled, grading should not be collapsed into one pass-rate. For a classification task the natural metric family is the confusion matrix, which keeps results on the positives separate from results on the negatives.